`.unsupportedGenerationGuide`, a case of Apple's `LanguageModelError`, signals that structured output was requested from a Claude model whose declared capabilities lack it. Structured output means asking for a `@Generable` Swift type with `generating:`. Claude for Foundation Models, in beta for the OS 27 betas, throws this error and does not silently degrade the request. Every compiled-in `ClaudeModel` constant includes structured output among its capabilities.